Everything is installed on Mei-Lin's machine, and both sign-ins went through. She is now looking at an empty prompt, unsure how to phrase a first request for the Workday app that her department asked her to extend.

Once the Workday Developer Agent plugin for Claude Code is set up, using it takes two moves. She opens a Workday Extend project in her IDE, either VS Code or Cursor, and she asks Claude for the change she wants. The plugin's marketplace listing offers three example prompts to try: "Scaffold a new page in my Extend app", "Add a business object" and "Fix this WQL query". Since her app needs a new page, Mei-Lin can start with the first one. The open project matters because Claude hands such tasks to Workday's Developer Agent, which does the file work.